A high school band director chats with an AI assistant about music theory, then fundraising letters, then the history of marching bands. It handles all three smoothly. Later he finds that one date it gave was wrong, although it was stated as firmly as everything else. He can't see how something so broad could be so sure of a mistake.

Claude Academy's AI Fluency for K-12 Educators course traces both traits to one cause. Generative AI, the kind that creates new content, is trained on massive amounts of text and then refined to follow instructions. That process is why it can discuss almost any topic, and it is also why it can sound confident when it is wrong. For the band director, the tone of an answer tells him nothing reliable about its accuracy, so he should verify dates and similar details before using them in program notes.